**Q: I assumed EFS only kicks in for the Claude models that require data retention, and the rest of our calls skip it. Is that right?**

That assumption is wrong on Claude Platform. Once Enterprise Frontier Safeguards (EFS, in beta) is enabled in a workspace, each request to each model in that workspace falls under it, including models with no data retention requirement. A single workspace can't have EFS for some models and skip it for others.

When only part of your traffic should use EFS, divide it by workspace. Put the EFS traffic in a workspace that has EFS enabled and the remainder in one that doesn't. Your application then picks the workspace through the API key or the workspace ID.